# 100,000 requests or 256 MB

A job of 150,000 Claude Messages requests does not fit in one batch, and neither does a job of 20,000 requests that add up to 300 MB. The first passes the count limit of 100,000 requests, while the second passes the size limit of 256 MB. Both caps apply to a single Message Batch in the Message Batches API, and the batch is bound by whichever it hits first.